A recipe app uses one helper agent per day of a weekly meal plan. The designer wants each day's card to fill in gradually, yet the helpers send their work straight to the lead agent and the cards stay empty while it is written.

In Claude Managed Agents (beta), the remedy is a prompt change. Each subagent in a multiagent session has its own thread, and live previews on that thread's stream cover plain assistant text only. A reply to the coordinator rides `agent.thread_message_sent` and gets no preview. The subagent's prompt must therefore impose an order: write the answer as a plain message in the thread, and report afterwards. For example:

```
Write the day's menu as a plain assistant message first.
Only then report it to the coordinator.
```

With that in place, open the helper's thread stream with `event_deltas%5B%5D=agent.message` in the query string to receive the text as it is generated.